The `content` field of a `tool_result` block can carry an error message when a client tool throws during execution on the Claude API. Pair the message with `"is_error": true` and send it in a `user` message. Claude can respond by trying the tool again or by telling the user what happened.

```json
{
  "role": "user",
  "content": [
    {
      "type": "tool_result",
      "tool_use_id": "toolu_01A09q90qw90lq917835lq9",
      "content": "ConnectionError: the weather service API is not available (HTTP 500)",
      "is_error": true
    }
  ]
}
```